**`fallbackModel` option**

`fallbackModel` is a field of the `Options` object passed to `query()` in the TypeScript Agent SDK. It names the model to use if the primary model fails. Its type is `string` and its default is `undefined`. To supply more than one fallback, give it a comma-separated list of models inside that single string.